Dynamic workflows, the Claude Managed Agents feature through which an agent writes programs that run many agents and then starts runs of those programs, is offered through the Managed Agents API. Three platforms carry it: the Claude API, Claude Platform on AWS, and Claude Models on Google Cloud (Anthropic managed). Its status is beta on each of the three.